A graduate student in marine biology has field notes, photos of samples and data files scattered through Wander. She wants Claude to tidy them up, but she worries about a bad edit, and she wonders when a note would be published or removed.

The component that applies is wander-notes, part of the Wander.md plugin in the Claude marketplace. According to its listing, wander-notes searches, reads, creates, edits and organizes Wander notes. It keeps images and files in a vault, so her sample photos and data files have a place to be stored. It also shows history and undoes changes, which means she can review what was altered and have an unwanted edit reversed.

On her last question, the listing attaches a condition to two actions: wander-notes publishes or deletes a note when asked.